# How to Add `validate-plugins` to a Marketplace Repo's Pull Requests

`validate-plugins`, from anthropics/claude-plugins-community, is one composite GitHub action that runs every CI check for a Claude plugin marketplace repository. Any `*-plugins` repo is meant to use it unchanged.

**1. Create the workflow.** This job follows the PR example in the action's README:

```yaml
jobs:
  validate:
    runs-on: ubuntu-latest
    permissions:
      contents: read
    steps:
      - uses: actions/checkout@v4
        with:
          fetch-depth: 0
      - uses: anthropics/claude-plugins-community/.github/actions/validate-plugins@<PINNED-SHA>
        with:
          marketplace-path: .claude-plugin/marketplace.json
```

The job has `contents: read` permission, and the checkout with `fetch-depth: 0` comes before the action. The value given for `marketplace-path` is also that input's default.

**2. Pin the action.** Replace `<PINNED-SHA>` with a commit SHA. The reference must always be a commit SHA and never `@main`.

**3. Pin the CLI.** The action installs the `@anthropic-ai/claude-code` package to do its validation, and the `claude-cli-version` input selects the version. Consumers must set this input to a specific version and let renovate or dependabot bump it. Its default, `latest`, exists only as a fallback.

**4. Declare per-file entries if the repo has them.** Some repos keep one marketplace entry per file, such as `.claude-plugin/plugins/<name>.json`. Those repos add `entries-dir`:

```yaml
        with:
          marketplace-path: .claude-plugin/marketplace.json
          entries-dir: .claude-plugin/plugins
```

Setting `entries-dir` turns on two of the action's policy rules, known as invariants. I6 requires that `plugins/<x>.json` has `.name == "x"`, and I7 requires that a PR does not edit the assembled `marketplace.json` directly.